**Which plugins need a security review**

Three kinds of plugin deserve review in a Claude Enterprise organization: those declaring something like an MCP server or a CLI, those whose scan did not read as a pass, and those whose scan ended in an error. The Plugins API shows them as `reach` of `remote`, `content_scan.assessment` of `warn`, `fail`, or `unknown`, and `content_scan.status` of `errored`, which carries no assessment. A failed scan that someone allowed in claude.ai may appear as a warning, so dropping `warn` from the tests means accepting all such scans.